**Q: On a Mac, using Claude Code over SSH. Copying does nothing in iTerm2 or in Terminal.app. Is there a setting I'm missing?**

There is one for iTerm2, but not for Terminal.app. Over SSH and outside tmux, Claude Code delivers copied text to your terminal as an OSC 52 escape sequence, and the terminal chooses whether to put it on the clipboard.

iTerm2 ignores OSC 52 until you turn on **Settings > General > Selection > Applications in terminal may access clipboard**. macOS Terminal.app doesn't support OSC 52. In Terminal.app, you can hold `Fn` while dragging to use the terminal's native selection, then copy with `Cmd+C`.